**Q: `ant` is printing a note on stderr about which credential it's using, and it isn't my signed-in profile. What outranks what?**

Check your environment for `ANTHROPIC_API_KEY` or `ANTHROPIC_AUTH_TOKEN`. Either variable beats the active profile, and it also beats a profile selected with `ANTHROPIC_PROFILE`. When that happens, Claude API requests go out with the variable's credential, and `ant` writes the stderr note to let you know.

If you want the profile, unset the variables:

```bash
unset ANTHROPIC_API_KEY ANTHROPIC_AUTH_TOKEN
```

With the latest version of `ant`, passing `--profile` also works, because requests then ignore both variables as long as no key or token is piped to the command.